**Which Anthropic organization goes with our AWS account for Bedrock ZDR? I figured I'd pick any and switch later.**

Switching isn't self-service: you can't unlink an AWS account yourself. For zero data retention (ZDR) on Amazon Bedrock, use the organization on the Claude API that holds your user profiles, whose IDs attribute requests to your end customers.

Two situations need a different move. If your user profiles are on Claude Platform on AWS, ask your Anthropic account team how to get ZDR. If your company reaches Claude only through Amazon Bedrock and has no organization, have the admin create a free account in the [Verification Portal](https://portal.anthropic.com) and select **Company or organization**. That happens before you request access in AWS, and you create your user profiles in that organization later.